**Why does a Go tool definition for Claude set the name as a plain string but wrap the description? And where do the parameters go?**

Those are the shapes `anthropic.ToolParam` uses in the Claude Go SDK. `Name` takes an ordinary string, while `Description` is set through the `anthropic.String` helper. The parameters go in `InputSchema`, written as a map under `Properties`, with no struct tags:

```go
addTool := anthropic.ToolParam{
    Name:        "add",
    Description: anthropic.String("Add two integers"),
    InputSchema: anthropic.ToolInputSchemaParam{
        Properties: map[string]any{
            "a": map[string]any{"type": "integer"},
            "b": map[string]any{"type": "integer"},
        },
    },
}
```

Each key names one input, and its value is another map describing that input's type. Generating a schema from `jsonschema` struct tags is a feature of the beta tool runner; `ToolParam` is what a manual tool loop uses.